An amateur astronomy planner chains lookups for cloud cover, moon phase and target altitude. The developer wants Claude to weigh each result before the next lookup and to build on its earlier reasoning later. Meanwhile, the app rewords old user messages before resending them.

Weighing each result is interleaved thinking: Claude thinks between tool calls, about each result, before it acts.

Building on earlier reasoning falls under a separate Claude Platform feature, preserved thinking, which has two conditions. Claude uses thinking blocks (its worked reasoning) from earlier turns only if the current model can read them, and only if nothing before them has changed: not the system prompt, not the tools, not earlier messages. Rewording old messages breaks the second condition for any thinking blocks that follow them, so the planner should resend its history untouched.